**New to this. I've got my key in `$ANTHROPIC_API_KEY` and want to see my deployment runs from the terminal. Where does the key go in curl?**

Put it in an `Authorization` header as a bearer token. This curl command calls List Deployment Runs, the beta Managed Agents endpoint on the Claude API:

```bash
curl https://api.anthropic.com/v1/deployment_runs \
    -H 'anthropic-version: 2026-10-21' \
    -H 'anthropic-beta: managed-agents-2026-04-01' \
    -H "Authorization: Bearer $ANTHROPIC_API_KEY"
```

Keep the double quotes on the last header so that your shell expands the variable; inside single quotes it would send the literal text `$ANTHROPIC_API_KEY`. The other two headers set the API version and the `managed-agents-2026-04-01` beta. This form is for `api.anthropic.com`. Claude Platform on AWS signs the request with AWS credentials instead, and Google Cloud (Anthropic managed) uses a Google access token.